A company with several AWS accounts that call Claude should decide, account by account, which ones are meant to have its Anthropic programs. Two behaviors make the choice matter. Approvals that the organization already holds can apply as soon as an account is connected, and removing the connection or moving the account to a different organization is something Anthropic alone can do. The connection in question is a linked cloud account, so accounts that shouldn't have the programs stay unlinked.